A Claude sign-in button is the login option that lets people who signed up with Claude get back into your product. If your connector supports signing up with Claude (a Beta Service), put the button beside your other login options, since these users have no password with you. The rest of the login page has to keep working too, because some people never see the dialog box in Claude that offers **Continue with Claude**. You also need a plan for users who lose access to Claude.